**Finding out which kinds of artifacts an organization created on a day**

An administrator who wants to see one day's artifact creation across an organization, split by MIME type and by shared versus unshared status, needs an API key carrying the `read:analytics` scope. With that key, the Claude API returns the whole set of buckets formed by crossing `artifact_type` with `is_shared`, which it calls a cube. The request that produces this daily breakdown is Get Artifact Activity, sent as a GET to `/v1/organizations/analytics/artifacts`.